While mapping which rules serve which teams, an operations lead at a publishing house finds one rule whose list of workspaces is blank and asks whether that means it serves none.

Not necessarily. In the `anthropic_federation_rules` data source of the Anthropic Terraform provider (public beta), `workspace_ids` is a list of strings holding the tagged IDs of the workspaces a federation rule is enabled for. It may be empty for older rules that carry only the legacy `workspace_id` binding. The list is also ignored at exchange time when `applies_to_all_workspaces` is true, because that flag enables the rule for every workspace in the organization. Reading both fields together gives a fuller picture:

```hcl
data "anthropic_federation_rules" "all" {}

output "workspace_map" {
  value = { for r in data.anthropic_federation_rules.all.items : r.id => {
    all = r.applies_to_all_workspaces
    ids = r.workspace_ids
  } }
}
```